The activity log for a ferry operator's timetable agent used to show lines such as "action: type". Since the latest deployment on Claude Opus 5.6, the action column is blank, although calls keep arriving.

The logger reads a field from the wrong version of computer use, the client-side tool that lets Claude drive a desktop. With the earlier `computer_20251124` tool, the requested action sits in `input.action`. The computer toolset (`computer_toolset_20260801`) splits the actions into member tools. Each `tool_use` block names the member in its `name` field and marks where it belongs with `toolset_name`, so a click carries these fields:

```json
{"name": "left_click", "toolset_name": "computer"}
```

The fix is to log and dispatch on `name`, which holds values like `screenshot`, `left_click`, `type` or `zoom`, for blocks with `"toolset_name": "computer"`.